**Numbered summaries as reranking input**

For Claude to choose among retrieved documents by number, each candidate needs a label. The Claude Cookbook guide on retrieval augmented generation (July 2, 2024) writes every candidate in the form `[i] Document Summary: {result['metadata']['summary']}`, joins the entries with blank lines into `joined_summaries`, and encloses them in XML tags below the query. Full document text is left out of this prompt.

```python
prompt = f"""
Query: {query}
...
<documents>
{joined_summaries}
</documents>
...
"""
```

The Python function that assembles this input is `rerank_results(query, results, k=5)`, in which `k` is the number of documents to select.